Projections, differences between two series and values for a single date go in the written part of the merchant agent's answer in Anthropic's anthropics/commerce-agents repository, alongside the comparison used and the one caveat that alters how the figures read. Measures that a tool returned during the conversation are displayed, each with its segment, through `present_metrics`. If the movement has an operational origin, the final chip hands off to the flow that acts on it. This layout is specified by the `performance-insights` skill.